The `limit` value on the Claude Admin API member list leads to three different outcomes, depending on the client that sends it.

| Client | Call | Outcome |
| --- | --- | --- |
| Python SDK | `client.beta.organization.users.list(limit=10)` | Page size; the iterator keeps fetching |
| curl | `GET /v1/organizations/users?limit=10` | One page per request |
| `ant` CLI | `ant beta:organization:users list --limit 10` | Caps the results |

The CLI's capping behavior covers the member, invite, workspace, workspace-member and API-key lists. On most other `ant` list commands, `--limit` sets the page size.